An engineer is cutting Claude API costs for a tool that solves hard scheduling puzzles. The new-generation model missed the quality bar at low effort, then cleared it by a single point at medium. Should medium become the setup to beat?

Not yet. In the model × effort cost walk, a cell (one model tier at one effort) gets a second run before promotion to incumbent whenever its margin over the pre-registered quality floor sits inside the noise bar, the score swing seen across repeat runs. The incumbent's cost prunes other cells, so a lucky pass can discard the true winner.

A replay of a measured migration on a frontier-hard eval hit this case: the low-effort entry cell failed the floor, and the same tier at medium passed by one point, inside the noise bar. The engineer should rerun medium before promoting it.